**I spend most of my day in Claude Code and I'd rather not keep hopping between tools to fine-tune a model. Someone told me the Hugging Face Skills plugin lets me stay put. Is that right?**

That matches what the plugin's marketplace listing claims. According to the listing, Hugging Face Skills lets you train and fine-tune language models using TRL with cloud GPU infrastructure, all without leaving Claude Code. The same claim extends to four other kinds of work: creating and managing datasets with SQL-based querying, running model evaluations, tracking experiments, and publishing research papers. You do need a Hugging Face account and an HF_TOKEN for authentication to use the plugin.